# What `/subpoena-triage` drafts and what still needs checking

The litigation-legal plugin in Anthropic's claude-for-legal repository describes every output as a draft for attorney review. Its `/subpoena-triage` skill, which handles a subpoena served on the company, shows how that works for four parts of a response.

**Objections**
- *Drafted:* a structured outline in which each objection has a legal basis with a pinpoint citation from the forum's researched rule, a specific application to categories and custodians, and a rating of strong, reasonable or weak.
- *Left open:* the final objections letter, which the user finalizes, often with outside counsel.

**Privilege**
- *Drafted:* a first-pass read. The skill expects attorney-client privilege or work product to be implicated almost always for anything legal-related, and often where in-house or outside counsel took part in communications. Trade secret, HIPAA (if applicable), state privilege and common interest are also checked. A privilege log will be required, in the format set in `~/.claude/plugins/config/claude-for-legal/litigation-legal/CLAUDE.md`.
- *Left open:* the final call on privilege, which belongs to counsel.

**Production**
- *Drafted:* a compliance plan, included because some requested material is often produced even when the company objects. It covers the likely production scope after objections, custodian names and systems, the date range, and the privilege log's format and fields.
- *Varies by case:* who reviews for privilege (in-house, outside counsel or contract reviewers) and the production format (TIFF plus load file, native or PDF), which follows the subpoena or a negotiated protocol.

**Objection deadline**
- *Drafted:* a date taken from the researched rule.
- *Warning:* no single number can be assumed without checking the applicable rule and local variant, because these deadlines often run from whichever comes first, the compliance date or a fixed number of days after service.